**Stopping an attached simulator immediately**

A simulator that you started yourself, in Device Hub or Apple's Simulator app for instance, keeps running because Claude Code Desktop leaves externally booted devices out of its automatic shutdown. When you want the device attached to the pane turned off now, there's a manual route. At the top of the iOS Simulator pane, a macOS public beta feature, clicking the device's name opens a menu. For an attached iPhone 17, the entry to choose there reads **Shut down iPhone 17**.